The EDEN by Basecamp Research connector, which gives Claude research-use-only access to Basecamp Research's biological foundation model EDEN, offers six tools:

```
generate_antimicrobial_peptides
predict_immunogenicity
create_dataset_upload
create_dataset_download
list_datasets
delete_dataset
```

Two of the tool names match the connector's capabilities of antibiotic design (EDEN-AMP) and vaccine target prioritisation (EDEN-Immunogenicity). The remaining four names all refer to datasets.